**Questions about who does what in a Claude API tool call**

*How does Claude learn that a tool exists?*
The developer's program lists it in a `tools` array, which goes in the Messages API request next to the user's message. A calendar assistant might list one tool there, named `create_calendar_event`.

*Who chooses whether the tool gets called?*
Claude does. With `claude-opus-5-6` and `tool_choice={"type": "auto", "disable_parallel_tool_use": True}`, the model weighs what the user asked for against the tool's description and determines whether a call is needed.

*Who actually creates the calendar event?*
The developer's code. For a tool defined in the request's `tools` array, Claude supplies the tool name and the arguments, and the application does the work, for example by calling a calendar API. A response with `stop_reason: "tool_use"` means that Claude is waiting for the application to send the result back.

*How many requests does one tool call take?*
Two. The minimal program has one tool, one user message, one tool call and one result. In the Anthropic Python SDK, the first `client.messages.create` call returns Claude's tool call, and the second delivers the result and returns the final answer.

*How does the program know that the exchange is over?*
In this single-tool, single-turn case, the second response from `claude-opus-5-6` has `stop_reason` set to `"end_turn"`, and its content is natural language meant for the user. For a request to schedule a 30-minute sync, the reply can read: "I've scheduled your 30-minute sync with Alice and Bob for Monday, March 30 at 10am."